**I'm looping over the service accounts in a Claude API workspace and tried `page=2`, like I do with other APIs. Isn't `page` a page number?**

It isn't. On the List Service Account Workspace Members endpoint (`GET /v1/organizations/workspaces/{workspace_id}/service_accounts`), the optional `page` query parameter is a string holding an opaque cursor, and you get that cursor from the `next_page` field of the previous response.

Make the first request without `page`. If `next_page` in the response is a string, pass it unchanged as `page` in the next request, and repeat. When `next_page` is null, there are no more results and the loop can stop. The `limit` parameter controls how many results each page holds, 20 by default. Each request needs an OAuth access token with the `org:admin` scope, not an Admin API key.